Turning off prompt validation in Inference hooks stops both prompts and tool calls from going to the organization's endpoint. The Claude Compliance API records this state as `validate_prompts` on `inference_hooks_config_updated` activities from `GET /v1/compliance/activities`. A missing or null value depends on the kind of record. For a save, it occurs when the setting was omitted, is unavailable to the organization, and prompt validation is on, all together. For the record created by turning Inference hooks on (that record sets `enabled` to false), expect null or absent except where prompt validation was off or file validation was on.